**I've got page reading and clicking working in my browser driver. What should those methods hand back, and what if a page has no text at all?**

In the beta browser toolset of Anthropic's Python and TypeScript SDKs (`BetaAbstractBrowserToolset20260801`), six members return a string: `read_page`, `get_page_text`, `find`, `read_console`, `read_network`, and `javascript_exec`. Claude reads the string as you returned it. An empty string shows up for Claude as `(empty)`.

Action members such as `left_click` return either nothing or one line of text. Claude first reads a short confirmation, for example `Clicked.`, and then your line, if you returned one, in a separate text block.